Anthropic released `text_editor_20250429` on April 29, 2025, as the Claude 4 version of the text editor tool, the tool that lets Claude view and modify text files. The release made two changes. It removed the `undo_edit` command while keeping all other capabilities, and it updated the tool name to reflect an architecture based on `str_replace`, the command that replaces an exactly matched piece of text in a file.